# `FORCE_PROMPT_CACHING_5M=1` in Claude Code

`FORCE_PROMPT_CACHING_5M=1` makes Claude Code use the five-minute prompt cache time to live (TTL) for both request buckets, the main conversation and everything else. It is first in the precedence order, so it beats bucket environment variables, bucket settings, a subagent's `cacheTtl`, and `ENABLE_PROMPT_CACHING_1H=1`. It suits three situations: debugging cache behavior, comparing the five-minute and one-hour TTLs, and overriding a longer TTL that comes from managed settings.

```bash
export FORCE_PROMPT_CACHING_5M=1
```